An array that holds only its first item, when more were expected from the Claude API, may be caused by the item schema ending in a long free-text field like a note. The repair has two parts. The free-text property becomes required, with `null` permitted if the input might not have it, and a short required property is placed after it. This issue occurs in the JSON outputs mode of structured outputs.